**Staging and production are separate Google Cloud projects. Why does only staging reliably reject edited histories on Claude Opus 5.5?**

Check when each project first called Claude. On Claude Models on Google Cloud (Google managed), the 400 error for a failed prefix check on Claude Fable 5.1, Claude Opus 5.5, Claude Sonnet 5.5, and Claude Haiku 5.5 applies to projects that first used any Claude model there on or after August 31, 2026. The prefix check confirms that the content before a thinking block (`system`, `tools`, earlier messages) hasn't changed. If staging started after the cutoff and production before it, production can get either the 400 error or no error while the beta setting `prefix_mismatch_behavior` is unset. Silence in production doesn't prove the thinking is valid.